An engineer building a support chatbot sees Anthropic's C# SDK fail on a real API response containing a value it doesn't recognise. She patches it locally and asks whether anyone else needs to hear about it.

According to CLAUDE.md in anthropics/anthropic-sdk-csharp, bugs that originate upstream are worth flagging as such even when a local patch lands first. The symptom shows where to point. If the SDK's generated types can't deserialize or validate a real API response, as with a missing "required" field, an unknown enum member or a nullability mismatch, the bug points at the OpenAPI spec from which much of the SDK is generated. Broken generated infrastructure, such as retries, SSE parsing, serialization or disposal, points at the generator, and fixing it there fixes every SDK. Her unknown enum member is a spec problem, so she flags it as one.